# Pre-change checklist: three Claude Desktop edits that can take something away from users

Each edit below to Claude Desktop's managed configuration can remove plugins, a connector or folder access. Check the matching item before deploying.

**Moving a plugin marketplace (`allowedPluginMarketplaces`)**

- Note the old marketplace's name.
- Put that name in the new entry's `expectedName`, in the same change that moves the entry to its new source. Claude Desktop v3.6556.1 (2026-10-22) began keeping installed plugins under that condition.
- Find the plugins that the marketplace takes from another repository. These are uninstalled even when `expectedName` matches.

**Making a remote connector opt-in (`managedMcpServers`)**

- Confirm that the entry is a remote one, the kind for which v4.29.0 (2026-10-27) added `defaultState`.
- Add this member to the entry:

```json
"defaultState": "off"
```

- Expect current users to be affected. Adding `"off"` to a connector in use turns it off for everyone who has not switched it on.
- Tell people where to find it. The connector joins a person's sessions only after they turn it on under Connectors in the + menu.

**Editing folders for SSH hosts (`allowedWorkspaceFolders`)**

- Write each entry as a full path for that host. Version 3.6556.1 accepted `~/work` but not `work`, and on Windows `C:\work` but not `\work`.
- Remove every `..` from the paths.
- Replace a symbolic link that is listed inside another listed folder with the folder that it points to.
- Remember the result of a miss: the entry is left out and allows nothing.